"In-Meeting Apps", "Immersive Experiences" and "Collaborative Apps" are the guides in the `zoom-general` use-case index for apps that run inside Zoom. The skill is part of the partner-built Zoom plugin in anthropics/knowledge-work-plugins. "In-Meeting Apps" builds Zoom Apps that run directly inside meeting and webinar contexts, "Immersive Experiences" uses the Zoom Apps Layers APIs for custom in-meeting visuals, and "Collaborative Apps" builds shared in-meeting app state and interactions.